**Q: If I run `/analyze-option-vol` from the LSEG plugin and give it nothing but an underlying, it fills in the rest, right?**

Yes. In this command from the LSEG Financial Analytics Plugin, the underlying asset is the only required input, and the other three have defaults. An omitted strike price defaults to ATM (at the money). An omitted expiry date or tenor defaults to 3M, or three months. When neither call nor put is specified, the command covers both. Supplying just "EURUSD", for example, leads to an at-the-money, three-month analysis of both the call and the put. Any of those three optional values can be given instead when a particular strike, expiry or side is wanted.